Granular spend controls are an admin feature of Claude business plans, announced by Anthropic on August 20, 2025. They let admins set spending limits at two levels: the organization level and the individual user level. Anthropic's stated purpose for the limits is to stay within budget while maintaining flexibility for essential projects.